A beekeeping advice service keeps a config file that marks which Claude models need careful history handling. Its maintainer guessed that "anything version 5 or later" would do and wants the exact list instead.

The feature in question is preserved thinking, which decides whether a model can use a thinking block (earlier reasoning) that the app sends back. Nine models have it:

- Claude Fable 5.2 and Claude Fable 5.1
- Claude Mythos 5.2 and Claude Mythos 5.1
- Claude Opus 5.6 and Claude Opus 5.5
- Claude Sonnet 5.6 and Claude Sonnet 5.5
- Claude Haiku 5.5

Claude Opus 5, Claude Sonnet 5, Claude Fable 5 and Claude Mythos 5 aren't in the set, so the guess was too broad. The config also needs a platform column, since some cloud offerings list only part of the set. Amazon Bedrock (not bedrock-runtime), for example, lists four of the nine.